Two jobs sit on the desk of Rafael, a relationship manager at a private bank. One family is opening its first account, and a long-standing client's file is due for its regular update. He asks whether a single tool can handle both from the documents onward.

The KYC Screener plugin on the Claude marketplace contains a component named `kyc-screener`, and its listing says to use it for new-client onboarding or periodic refresh. Rafael's two jobs match those two uses.

As the listing describes it, `kyc-screener` does four things. It parses an onboarding document packet. It runs the firm's KYC/AML rules engine, where KYC is "know your customer" and AML is "anti-money laundering". It screens against sanctions lists and PEP lists, PEP being short for politically exposed person. It also flags gaps for escalation, so Rafael can see what has to be passed up for the new family or the existing client.